The ai-governance-legal plugin's policy-monitor skill (anthropics/claude-for-legal) covers triage results with CONDITIONAL or APPROVED outcomes in its sweep for AI policy drift. From each one, Claude is told to extract the use case classified, the tier assigned and the conditions imposed. It then flags new use case categories not in the registry, conditions that imply policy commitments (such as "must disclose to affected parties"), and newly approved practices that expand the policy's scope.